**Question:** I look after our Amazon Bedrock setup and missed the Claude platform news from September through November 2025. Anything aimed at Bedrock or Vertex AI that I should know?

**Answer:** Two changes. On September 29, 2025, Anthropic introduced global endpoint pricing for Amazon Bedrock and Vertex AI. That change left Claude API pricing unaffected, so workloads calling the Claude API directly saw no price change from it. Then on November 21, 2025, search result content blocks became available on Amazon Bedrock with no beta header required. The scopes differ: the pricing change covered both Bedrock and Vertex AI, while the search result change named Bedrock only.